An `Activity` record tells you that a user acted, but mapping out members, roles, and directory groups across a Claude Enterprise tenant's linked organizations takes different calls. So does checking the effective settings that apply to each organization. Anthropic's Compliance API provides both: endpoints that enumerate organizations, users, roles, and groups, plus read access to settings. Call them with a Compliance Access Key that has the relevant scope.